Personalized instruction in the classroom and unlimited private tutoring at home, for young students across the US, are the two services behind one of the education companies profiled in Anthropic's customer case studies. Both the development of its platform and the creation of its educational content are powered by Claude through the Claude Platform. The company is Super Teacher, a small North American AI tutoring platform for elementary schools whose founder is Tim Novikoff.